`The repository git config defines a filter driver whose name cannot be neutralized (contains "=" or a newline)` is a Claude Code error raised during worktree creation. A filter driver is a shell command defined in git config, and Claude Code skips the repository's own drivers when it makes a worktree. To clear the error, open `.git/config`, rename or remove the offending filter driver, and retry.